Claude for Nonprofits is one of Anthropic's industry solutions, a group of specialized resources and connectors for regulated and vertical industries. It provides getting-started material and three connectors, for Benevity, Blackbaud and Candid. A connector is an integration that links Claude to an external tool or data source so that Claude can work with it.